**Delete Spend Limit in a Claude Console organization**

The Claude API's Delete Spend Limit endpoint (`DELETE /v1/organizations/spend_limits/{spend_limit_id}`, among the beta organization endpoints) lets a Claude Console organization delete its organization limits and its workspace limits. It does not delete the organization's `usage_tier` limit. Deleting organization and workspace limits through the API is in an early access preview. Claude Enterprise organizations get different behavior from the same endpoint, which for them deletes per-user overrides.